**Spotting a changed prefix from usage counters**

If the second turn of a conversation shows zero cache reads, the request prefix changed between turns. The anthropics/commerce-agents reference agents expose the numbers needed for this check at two levels. Per call, `log_model_call` writes one line of usage counters and that call's time on `shopping_agent_runtime.orchestrator` and `merchant_agent_runtime.orchestrator`. Per turn, the counters are summed across calls by `usage_totals` in `commerce_common/turn.py` and reported as `usage`, alongside `elapsed_ms`, on `turn_complete`.